Before an administrator can connect Claude to the company's identity provider, three things have to be in place: the right Claude role, the right level of access in the identity provider, and a domain already verified in the Claude organization's settings. Team and Enterprise plans accept an Owner or Primary Owner, while a Console organization with a parent organization calls for an Admin. When the identity provider for single sign-on is OneLogin, the access level needed there is Super User.